Designing a workflow, writing Dashboard step content, triggering a notification, managing subscribers and preferences, and adding an in-app Inbox are all tasks that come up when building multi-channel notifications with Novu. Each of these five tasks is among those covered by the skills in one Claude marketplace plugin, the one named Novu.